Letter case matters when custom tools are listed as contributors, or non-contributors, of URLs for the web_fetch tool of a Managed Agents agent on Amazon Bedrock: tool names are compared exactly, and an upper case letter differs from its lower case form. In the `anthropic_beta_bedrock_agent` data source of the Anthropic Terraform provider, this rule applies to entries of both `except.tools` and `only.tools` under `web_fetch.url_sources.client_tool_results`, where each entry identifies its tool with the string attribute `name`.